**Q: Does Claude have a connector for Fingerprint, the fraud detection service?**

Yes. The Claude marketplace lists a connector called Fingerprint, which is the Fingerprint MCP Server. It connects Claude directly to Fingerprint's device intelligence platform, and its listing describes its purpose as "Fraud prevention through device intelligence." Through the connector, a user can do two broad things: query identification events and manage their Fingerprint workspace. Both serve the goal of detecting bots, account takeovers and suspicious activity. The listing has an "Add to Claude" button, and the user connects a Fingerprint account to begin working with the data from inside a Claude conversation.